Tomás manages marketing for a chain of climbing gyms. He wants every launch graphic made in Claude to respect the brand rules, keep approved wording intact and reveal which words are new. He is unsure what a written process for that should contain.

A skill, which is a set of steps written down for Claude, can hold this. An example skill called launch-design-process has five steps:

1. Lay out the requested artboards to the brand guidelines.
2. Use the approved quotes, numbers, and product lines word for word.
3. Cite where each one came from.
4. Apply the corrections from the first launch design.
5. List any wording that is Claude's own.

Tomás asks Claude for a skill with these steps in the chat where he made his first launch design, then saves it. The citations let him trace each line, and the final list shows which words still need approval or replacement.